**Q: My script timed out while adding a domain rule to a Claude Tag Bundle. My understanding is that I can just resend the same request. Is that safe?**

Yes. Create Bundle Domain, the Claude Tag API call that adds an entry allowing or blocking requests for the sessions that can use a Bundle, can be sent again after a timeout or a 5xx error:

```
POST /v1/organizations/claude_tag/bundles/{bundle_id}/domains
```

If the first attempt did store the Bundle Domain, the retry returns 409. A 409 on the resend therefore tells your script that the entry was saved.

Create Bundle, which makes the Bundle itself, behaves differently. Two Bundles can share a `display_name`, so resending that request creates a second Bundle; after a timeout or 5xx there, wait briefly and list the Bundles first.